The functionality criteria of the Canopy build plan, in Anthropic's archived repository anthropics/riv2025-long-horizon-coding-agent-demo, list what the JIRA-like Canopy app must do. CRUD (create, read, update, delete) operations must work for projects, issues, sprints, labels and components. Drag and drop must be smooth on the board and backlog, and sprints must be created, started and completed with proper state transitions. Search must return relevant results in under 100ms, and filters must run a JQL-like query syntax. The list also covers persistence in DynamoDB via the API, export/import that restores correctly, app-wide keyboard shortcuts, and no data loss under normal operation.